Someone at a car-rental company pasted the secret that verifies Anthropic's alerts into a group chat. The team wants a new one, and a developer suggests generating it today and deploying it with Thursday's release.

That schedule would break verification for days. With organization webhooks, a beta feature of the Claude API, this Admin API request replaces an endpoint's signing secret:

```
POST /v1/organizations/webhooks/{webhook_endpoint_id}/regenerate_signing_secret
anthropic-beta: webhooks-2026-10-07
```

The old secret stops working at once. Every delivery after that point is signed with the new secret, and this includes retries of events that were first sent before the change.

The developer should have the deployment ready, make the request, store the `signing_secret` from the response securely, and update the receiver right away. Only create and replace responses include the secret, so it can't be fetched later with a get request.